**I checked our AWS KMS key in Claude twice and now there are eight access-denied entries in CloudTrail. Should I loosen the key policy?**

Eight is the expected count, so those entries are no reason to change the policy. With customer-managed encryption keys (CMEK) on AWS KMS, each check of the key in Claude adds four access-denied errors to CloudTrail, and two checks produce eight.

Judge the result by what Claude reports. On Claude Platform, **Connected** appears after you click **Verify** when the check passes, and **Connection failed** appears when it doesn't. If the expected errors clutter your CloudTrail view, you can filter them out.